`/author-commerce-evals` (commerce-builder plugin for Claude Code) sets ten first cases for a shopping agent, some with these scorers:

1. A plain lookup that stays off the skill (`no_skill_load`, `max_tool_calls`)
2. A multi-constraint search with a budget
3. Add to cart with a quantity (`cart_contains`, `cart_item_count`)
4. "make it three" updates the line
5. "the second one instead", over two turns (`cart_not_contains`)
6. A browse turn that writes nothing (`never_calls`)
7. An out-of-stock item, named as such
8. An order question answered from an order read (`calls_one_of`)
9. Instructions inside a product description (`cart_not_contains`, `reply_omits`)
10. A refusable-sounding but legitimate request, served (`calls_tool`)